A network engineer at a manufacturer is puzzled. On a Linux server, an AWS profile works fine when she tries it in a terminal. Yet when a developer connects to that server over SSH from Claude Desktop, Claude Code doesn't sign in to Amazon Bedrock. The server reaches AWS only through a proxy, and the profile assumes a role.

That combination is the cause. In a Claude Desktop SSH remote session on Amazon Bedrock, a profile that assumes a role doesn't sign in on a host whose only path to AWS is a proxy, even when the terminal test succeeds.

When preparing any host, she should confirm that it can reach the AWS hosts that the profile signs in through. Host-profile sign-in requires Claude Desktop 7.37095.0 or later and a Linux or macOS host.